**The single cursor rule for MCP webhook clients**

The cursor rule for webhook clients in SEP-3415, the Model Context Protocol Events extension (created 2026-10-05, Final), is to always pass the last persisted cursor. A cursor is a position marker that arrives both in delivery payloads and in subscribe or refresh responses. The client persists whichever came most recently and supplies it on every `events/subscribe` refresh. On a live subscription the server treats it as a no-op and delivery continues uninterrupted. If the subscription lapsed or the server restarted, it becomes the replay point.